Session length and the consulted model's rates both shape what guidance costs in Claude Managed Agents (beta). An agent on `claude-sonnet-5` that consults `claude-opus-5-6` pays `claude-opus-5-6` rates for it, and the input grows because the primary thread's conversation up to that point is sent each time. Caching of that prompt needs no configuration, as it happens automatically. These exchanges are advisor consultations, a feature absent from Amazon Bedrock.